An engineering operations manager wants the research team and the contractor team to use different sets of models and different Claude Code rules. Today she posts the rules on a wiki page and trusts people to edit their local configuration to match.

Claude apps gateway, the self-hosted service between Claude Code and a model provider, ties these decisions to the groups in her identity provider (IdP). IdP groups map to three things: model allowlists, managed settings policies, and upstreams, which are the providers that receive the inference requests.

Enforcement is split between server and client. The gateway enforces model access server-side. For settings, the gateway selects each group's managed settings policy, and the Claude Code CLI applies that policy at the managed settings tier. She maps the research group and the contractor group to their own allowlists and policies in the gateway's configuration.